Three fiat formats cover cost basis figures: "$X.XXXM" from $1M up, "$X.XXK" from $1K up, and "$X.XX" below that, with "+" placed before gains and "-" before losses. The recommended place to gather the results is an HTML dashboard combining a styled table of costed assets, another of uncosted assets, and a financial issues summary, stored in the outputs folder and shared by link. Claude gets both the formatting rule and the dashboard recommendation from tres-cost-basis, a skill in the TRES Finance plugin for Claude Code.